**Seeing why calls failed in an MCP Inspector load test**

Failure counts alone do not explain a bad run, so the MCP Inspector load-test summary also tallies failure text by frequency. Suppose a server answered every call with `rate limited` in an `isError` result. The Inspector takes each such result's first text block, trims it to 200 characters and tallies it in `toolErrorMessages`. Messages thrown by calls that got no result, such as `Request timed out`, are tallied in `errorMessages`. Both lists hold up to ten distinct messages, the first ten seen, and lump the remainder into an `(other)` count.